Before changing any settings, an identity engineer at a retailer wants proof that locked-out buyers are being sent to Claude under two different addresses. Her company has a Claude Enterprise plan with SCIM provisioning from Microsoft Entra ID; the same check works for Console organizations using SCIM, while Team plans have no SCIM.

First she finds the email that SCIM sent. In Entra Admin Center → Enterprise applications → [Claude SCIM app] → Provisioning → Provisioning logs, she picks a recently provisioned person, inspects Modified attributes, and reads the value mapped to `emails[type eq "work"].value`.

Next she finds the single sign-on (SSO) email claim under Enterprise applications → [Claude app] → Single sign-on → Attributes & Claims. For an OIDC app, she would look in App registrations → [Claude app] → Token configuration.

If the two source attributes point to different fields, the mismatch is confirmed.